**Worked Example: Muting Audio with the Zoom Windows Meeting SDK**

This example applies the three-step pattern from the Windows Meeting SDK architecture guide in the Zoom plugin (part of Anthropic's knowledge-work-plugins repository) to one task, muting a user's audio. The guide says every SDK feature works the same way: get a controller (singleton pattern), implement an event listener (observer pattern), then register the listener and use the controller.

**Before the steps.** Controllers come from `IMeetingService`, the top-level service for joining, leaving and accessing features. A global function creates it. Its sibling `IAuthService`, which handles JWT and user login, is created the same way with `CreateAuthService(&authService)`.

```cpp
IMeetingService* meetingService;
CreateMeetingService(&meetingService);
```

**Step 1: get the controller.** The call has the form `meetingService->Get[Feature]Controller()`. Chat would use `GetMeetingChatController()` and video `GetMeetingVideoController()`; audio looks like this:

```cpp
IMeetingAudioController* audioCtrl = meetingService->GetMeetingAudioController();
```

**Step 2: write the listener.** Event interfaces are named `I[Feature]Event` or `I[Feature]CtrlEvent`. The audio listener derives from `IMeetingAudioCtrlEvent`, and the class has to implement every pure virtual method of that interface, not only the one shown here.

```cpp
class MyAudioListener : public IMeetingAudioCtrlEvent {
    void onUserAudioStatusChange(IList<IUserAudioStatus*>* lstAudioStatusChange) override {
        // React to audio events
    }
    // ... implement all pure virtual methods
};
```

**Step 3: register and act.** The listener is attached with `controller->SetEvent(listener)`, and after that the controller's methods do the work.

```cpp
audioCtrl->SetEvent(new MyAudioListener());
audioCtrl->MuteAudio(userId, true);
```